## OTLP endpoint in the Enterprise Admin Console

**OTLP endpoint** is the Enterprise Admin Console field that names an organization's OpenTelemetry collector. Once an administrator fills it in, Claude Code in the terminal sends OpenTelemetry metrics and logs to that collector. Traces go too, but only if **Export traces** is on. The data travels directly from the developer's computer to the collector and doesn't pass through Anthropic. Some sessions, such as a `claude ssh` session, send nothing to the collector.